A consultant named Aiko has two days to roll out the Claude add-in for Office at a client that uses Google Vertex AI. Her checklist has her writing a manifest by hand, registering directory attributes, and building a small startup service, all so traces reach the client's monitoring server.

The claude-for-msft-365-install plugin for Claude Code is the recommended and fastest way to set up a custom OpenTelemetry collector for a direct provider deployment of Office agents (Amazon Bedrock, Google Vertex AI, or a gateway). It lives in the anthropics/financial-services repository on GitHub:

```
https://github.com/anthropics/financial-services/tree/main/claude-for-msft-365-install
```

The plugin walks Aiko through generating the add-in manifest, registering Entra extension attributes, and standing up a bootstrap endpoint, the JSON endpoint that the add-in calls at startup. The two collector keys, `otlp_endpoint` and `otlp_headers`, come pre-wired. Configuring the manifest, Entra, or bootstrap channel manually remains possible.